**Q: I mistyped the version string and now every `/v1/compliance/*` call fails with a 400. I expected Anthropic to ignore a value it didn't recognize. What's the rule?**

Unrecognized values are rejected, not ignored. The Claude Compliance API requires the `anthropic-version` header on each request, and its value has to be one of the available API versions. When the value isn't an available version, or when it's empty, all endpoints respond with a 400 `invalid_request_error`. That explains why none of your calls got through.

Correct the string to an available version, for example `2026-10-21`:

```bash
curl --fail-with-body -sS \
  "https://api.anthropic.com/v1/compliance/activities?limit=1" \
  -H "x-api-key: $ANTHROPIC_COMPLIANCE_ACCESS_KEY" \
  -H "anthropic-version: 2026-10-21"
```

Don't fix it by deleting the header, which is required on every request.